**I've used Claude Code for a while, and a teammate told me the "How we Claude Code" session at Code w/ Claude 2026 was built around setting up a repo the way Anthropic's own engineers do. Is that right?**

Yes, your teammate has it right. "How we Claude Code," a workshop on the May 7, 2026 schedule of Code w/ Claude 2026 San Francisco, was meant to show how Anthropic engineers actually use Claude Code in their daily work. Anthropic's description told attendees: "You'll configure a real repo the way we do internally." It named four parts of that configuration: project context files, custom commands, hooks, and subagents. Thariq Shihipar of Anthropic was the listed speaker.